**How to add a custom connector to Claude on a Pro or Max plan**

A custom connector links Claude to a remote MCP server, an internet-hosted server that speaks the Model Context Protocol and gives Claude tools and data. Before adding one, decide whether you trust the server. Anthropic has not verified the services behind custom connectors, and once connected, Claude can read and potentially change data in them, as far as your own permissions allow.

On an individual Pro or Max plan, the steps are:

1. Open the connectors page, click "+ Add", and then click "Add custom connector."
2. Type the server's URL exactly as its provider documents it, path included, such as `https://example.com/mcp`. Click "Continue."
3. Review the name that Claude filled in. This name is what appears in the connectors list.
4. Look at Sign-in method. Claude detects one of three options, "OAuth," "API key," or "No sign-in," and you should switch it if the server needs a different one. Fill in the details that the chosen method asks for.
5. If the server expects further headers, for example a tenant ID, click "Add extra header" under Other options.
6. Click "Add."

Once the connector is configured, you control its use one conversation at a time. Click the "+" button on the lower left of the chat interface and choose "Connectors." Each configured connector has a toggle there, which enables or disables it for that conversation. While it is on, keep an eye on how Claude interacts with the service.